**I gave our search team a dedicated upstream in the Claude apps gateway, but their traffic still lands on the shared one. What did I miss?**

Check the order of `upstreams` in `gateway.yaml`. The gateway tries upstreams in the order listed, and one without a `groups` list serves every developer, including members of your search team. If that shared upstream appears above the team's own, it takes their requests first. Move any upstream with no `groups` list to the end, so it acts as the fallback behind the team-specific ones. If the order is already right, confirm that the group name matches what your identity provider sends, and that every replica runs Claude Code v2.1.314 or later, which `groups` requires.